`auto_update = false` under `[update]` in config.toml turned off the background check for updates in the Claude Science desktop app (since closed).

```toml
[update]
auto_update = false
```

On a Mac where Claude Science opened in its own window rather than a browser tab, the key required version 0.1.69 or later. Members could still check for and install an update from inside Claude Science. Because such an update could switch a Mac copy to its own window, the key didn't prevent that switch.